Limble CMMS and Onshape are the two systems in the Claude for Manufacturing known-systems registry whose vendors publish an MCP server but which the plugin does not count as supported connectors. They are Tier 1 in reach, yet they sit outside the supported four (Microsoft 365, Oracle NetSuite, Infor M3 and Autodesk Fusion). Step 12 of the `onboarding` skill reports them as an option without quoting their setup steps, and the `custom-connector` skill adds one when the plant chooses.